**`cache_creation_input_tokens` ≈ whole conversation, every Claude API request. Where do I start?**

Your prompt cache is being rewritten instead of extended. One explanation is that the prefix changes upstream of the breakpoint (the `cache_control` position), which a payload diff or cache diagnostics can pinpoint. Cache diagnostics is the opt-in, server-side request comparison on platforms that offer it.

Two other causes show nothing in either tool, so rule them out first:

1. **Check the model.** With thinking enabled on a model that strips prior-turn thinking blocks, invalidation happens server-side.
2. **Check the turn shape.** A single turn appending more than 20 positions pushes the previous entry out of the 20-block lookback window. A run of parallel tool calls collapses to one position.

If neither applies, diff consecutive payloads or use cache diagnostics.